**`claude --worktree` and MCP servers**

`claude --worktree` is the terminal command to use when you want a Claude Code session's stdio MCP servers to run in a Git worktree, an isolated copy of the project:

```bash
claude --worktree
```

Turning on **Worktree** in the Claude Desktop Code tab behaves differently. There, stdio servers from `.mcp.json`, `~/.claude.json`, and plugins start in the main checkout, apart from some sessions, such as an SSH session opened on a subfolder of the repository.